An internal-tools developer named Kofi is building a timeline of each run that moved Claude Design projects to claude.ai artifacts. He has been pairing starts with stops by guessing from timestamps, and he wrote extra logic for the case where several people halt the same run.

The Compliance API's activity feed (`GET /v1/compliance/activities`) makes both workarounds unnecessary. A `design_systems_migration_stop_requested` activity carries `design_systems_migration_id`, a value such as "dsmg_01HX...", which names the migration exactly as its `design_systems_migration_started` activity does. Kofi can join the two activities on that field.

His logic for repeated stops can be dropped too, because the feed holds at most one stop activity for each migration. Only an accepted stop request is recorded, so the feed cannot tell him about requests that were not accepted.